An operations lead at a startup is about to send Claude a vendor services agreement with the one-line request "check this." The trouble is that a clause that is harmless for one company can be painful for another, and that line gives Claude no way to know which case applies.

A contract review request to Claude should carry three things: the contract itself, the business context, and any aspects of the contract that worry the person. With these, Claude can identify what matters most for that situation.

The operations lead attaches the agreement and writes: "I'm reviewing a vendor services agreement for our marketing automation platform. We're a Series B startup with limited budget flexibility." He then lists his concerns: getting locked into something the company can't leave, keeping ownership of data and paid work, and having flexibility to adjust or exit.